**Seeing which RBAC Roles an organization has**

To find out what RBAC Roles exist in an organization, a caller of the Claude API sends a GET request to the roles collection under `/v1/organizations`. The operation that does this is named List RBAC Roles, and it belongs to the beta organization part of the API. No role identifier appears in the URL, because the request covers the organization's roles as a group.

```
GET /v1/organizations/rbac_roles
```